Token exchange, in which a client trades a secret for a session token, should stay out of a Claude Managed Agents sandbox that uses an `environment_variable` vault credential. Substitution works only on outbound requests: the secret replaces the placeholder on the way out, and nothing redacts the reply. A client running an OAuth client-credentials grant therefore receives the issued token in the sandbox unredacted. Perform the exchange yourself and store the resulting token in the vault.